**Q: Claude told me it can't read one of our Slack channels, but the channel is public. Shouldn't public mean it can read everything?**

Not quite. Claude Tag (Claude in Slack) can search public channels in your workspace, but search returns only what it finds. Reading a public channel's full history requires Claude to be a member of that channel.

To add it, open the public channel in question and run this from inside it:

```text
/invite @Claude
```

The invite has to be sent in the channel you want Claude to read, not in a DM or some other channel. Once Claude is a member, it can read that public channel's full history instead of relying on search results alone.